Self-hosted sandboxes in Claude Managed Agents became supported in the Anthropic Ruby SDK with version 1.42.0, released on 2026-05-19, which also included sandbox helpers. Three months later, version 1.65.0 (2026-08-19) added self-hosted sandbox memory and a web search config for Managed Agents.